**topics/<section>/SECTION.md in Clinical Trial Forecast**

`topics/<section>/SECTION.md` is a file that is not written in runs of the Clinical Trial Forecast skill, part of the anthropics/life-sciences repository. It is one of the points where a prompt's file layout differs from what a run actually contains. The skill's integrator prompt acknowledges the absence in its own words, saying that the file "may not exist".